The candidate supplier list in the Claude for Manufacturing supplier-quote-request skill is made up of the existing qualified suppliers for the commodity, taken from the ERP vendor records, plus the current supplier for comparison. Where the trigger was a supplier-caused flag, the implicated supplier stays on the list, clearly marked. The skill gives two reasons: the buyer needs to see the incumbent's price next to the alternates, and sometimes the answer is a corrective action with the incumbent rather than a switch.